**Q: Do PKCE and `state` matter in all of Zoom's OAuth flows, or just some?**

They apply to one flow only. The Zoom plugin's OAuth flows guide, in Anthropic's knowledge-work-plugins repository, lists both for User OAuth, the browser-based flow that uses the `authorization_code` grant type. The two are rated differently there: PKCE (Proof Key for Code Exchange, defined in RFC 7636) is optional, while the state parameter is recommended.

For the other three flows, the guide marks both as not applicable. An app built on Server-to-Server (S2S) OAuth, Device Flow or the Chatbot flow uses neither PKCE nor a state parameter. That includes Device Flow, even though a user does authorize the app in that flow.